Kwame wants a quick repository check inside Claude Code, so his mod runs git. His first draft assumed that a failing git command would throw an error, and it reported success on a folder where git had failed.

In the mods API, which hooks receive as `$`, `$.process.run` resolves to `{ exitCode, stdout, stderr }` when the command exits, whatever the exit code. Kwame has to check `exitCode` himself. The call takes an argument list and uses no shell. It rejects when the program can't start or is still running at the timeout, 30 seconds by default, so it belongs inside `try` and `catch`. This JavaScript hook handles a registered `/repo` command:

```javascript
on('command.run', { command: 'repo' }, async ($, e) => {
  try {
    const r = await $.process.run(['git', 'status'])
    return { text: r.exitCode === 0 ? r.stdout : r.stderr }
  } catch (err) {
    return { text: 'git did not start or timed out' }
  }
})
```